**Q: I've always started sales emails with "I wanted to reach out because..." Surely that's fine under the Common Room plugin's outreach guidelines?**

It isn't. The formats guide in the Common Room plugin's compose-outreach skill says an outreach email should not start with "I". The opening should instead acknowledge the specific signal, that is, the activity that was observed about the prospect, and begin with words such as "You", "Your team", "Saw that" or "Noticed". The guide's sample email shows the pattern: "Noticed your team has been deep in [feature] recently — you've hit [usage metric] in the last two weeks." The sentence starts with "Noticed" and describes what the recipient's team has been doing.